# Worked example: a debug trace that doesn't slow the agent

**Goal.** Using the Python Claude Agent SDK, record each `Write` or `Edit` call before it runs and after it succeeds, without making the agent wait for the logger.

```python
async def trace(input_data, tool_use_id, context):
    record = {
        "call": tool_use_id,
        "event": input_data["hook_event_name"],
        "session": input_data["session_id"],
        "cwd": input_data["cwd"],
        "agent_id": input_data.get("agent_id"),
        "agent_type": input_data.get("agent_type"),
    }
    asyncio.create_task(send_to_logging_service(record))
    return {"async_": True, "asyncTimeout": 30000}

options = ClaudeAgentOptions(
    hooks={
        "PreToolUse": [HookMatcher(matcher="Write|Edit", hooks=[trace])],
        "PostToolUse": [HookMatcher(matcher="Write|Edit", hooks=[trace])],
    }
)
```

`send_to_logging_service` is a function you define.

**The arguments.** A hook callback always receives three: the input data, the tool use ID and a context. The input data is a typed object with event details. Python reserves the context for future use, so `trace` ignores it; in TypeScript it carries an `AbortSignal` named `signal`.

**The record.** `session_id`, `cwd` and `hook_event_name` are present on all hook inputs. `agent_id` and `agent_type` arrive on tool-call hooks that fire inside a subagent, which is why the code reads them with `.get()`. The tool use ID, typed `str | None`, correlates the `PreToolUse` and `PostToolUse` events for one call, so it joins the two log lines.

**The return value.** The agent normally waits for a hook to return. An async output tells it to continue immediately. Python spells the field `async_` because `async` is a reserved keyword. The optional `asyncTimeout` limits the background operation in milliseconds, so `30000` is thirty seconds.

**The limit.** Since the agent has already moved on, an async output can't block the operation, modify it or inject context. `trace` can only observe.